Hana maintains a connector for a diagramming product and wants users to see the product's existing web editor right inside a Claude conversation. She would rather embed the site than rebuild it.

An MCP App, which is an interactive interface that Claude renders in the conversation, can embed a site in an `<iframe>`. Because external origins are blocked by default, Hana lists the editor's origin under `frameDomains` in the resource's `_meta.ui.csp`:

```json
{
  "_meta": {
    "ui": {
      "csp": {
        "frameDomains": ["https://editor.example.com"]
      }
    }
  }
}
```

The declaration alone doesn't make the embed work. Claude also has to allow these origins for her connector, so Hana needs both conditions met: the entry in `frameDomains` and Claude's allowance of that origin.